# Briefing: brand protection settings in the ip-legal plugin

**What it covers.** Brand protection is Part 6 of the cold-start interview in the ip-legal plugin, part of Anthropic's claude-for-legal repository. It is optional and applies to trademark work only; the skill tells Claude to skip it if the user does not practice trademark.

**What Claude asks.** Four items go into the `## Brand protection` section of the practice profile:

- Watched marks, meaning marks the user actively monitors for third-party use. The user lists them or answers "none — reactive only."
- Watch jurisdictions: US, EU, UK, or global via a watch service.
- Watch service: Corsearch, CompuMark, internal review of new TM (trademark) filings, or none.
- Monitoring cadence: weekly, monthly, quarterly, or on-demand.

**Why the answers matter.** According to the skill, they feed infringement triage and the portfolio renewal watcher. A mark on the watch list gets active monitoring. A mark left off it waits for reactive review.

**Keeping it current.** The skill names watched marks as one of the three parts of the profile most often adjusted after first setup, since marks are added and removed as the brand portfolio moves. The other two are enforcement posture and jurisdiction footprint. Because the profile is a plain text file, a revised watch list can be entered by editing it directly. For broader changes there are two commands:

```
/ip-legal:cold-start-interview --redo
/ip-legal:cold-start-interview --check-integrations
```

The first runs a full re-interview, and the second re-checks what is connected.